**Q: So skill-creator opened a browser page listing test prompts for my skill's description. I figured it's read-only and I just glance at it, right?**

It is editable. On the eval review page used by the skill-creator skill in Anthropic's claude-plugins-official repository, you can edit queries, toggle whether each one should trigger the skill, and add or remove entries. When finished, click "Export Eval Set", which downloads the file to `~/Downloads/eval_set.json`. If the Downloads folder holds several copies, such as `eval_set (1).json`, the most recent version is the one to use. The skill stresses this review step, stating that "bad eval queries lead to bad descriptions."